**I tried to filter Claude Enterprise invites by state and wasn't sure of the query syntax. Is it one value, or can I combine them? What order do results arrive in?**

You can combine them. On `GET /v1/organizations/invites`, pass `statuses[]` once per state. For outstanding invites only:

```
GET /v1/organizations/invites?statuses[]=pending
```

To add another state, repeat the parameter:

```
GET /v1/organizations/invites?statuses[]=pending&statuses[]=expired
```

The available states are `pending`, `accepted` and `expired`. With no filter, the Admin API returns invites in all three states in one list, most recent first. Listing requires an Enterprise Admin API key with the `read:members` scope, and a key with the read-only `read:org_audit` scope can make the call too.